For a genuinely new task in Claude Code, Anthropic's guide "Using Claude Code: session management and 1M context" points to an option that gives "zero rot", meaning none of the performance decline that comes with growing context, plus control over exactly what carries forward. The user notes the goal, the constraints, the relevant files and any approaches already ruled out, then begins from a clean session. Writing that brief costs more effort than having the model produce a summary with `/compact`, but the user's own judgment determines the context. The command for this is `/clear`.